Visitors to a chip designer's internal wiki see strings like `rbac_role_01N2pQrS8tUvWxYz5AbCdEfGh` on each team page, where a readable label should be. The page generator prints Claude Enterprise group data exactly as it arrives.

In the Compliance API, a group's `roles` array holds only the IDs of the roles assigned to that group. The readable text lives on the role records from List Compliance Roles (`GET /v1/compliance/organizations/{org_uuid}/roles`), which covers one organization per call:

```json
{
  "id": "rbac_role_01N2pQrS8tUvWxYz5AbCdEfGh",
  "name": "Compliance Reviewer",
  "description": "Read-only access to chat and project content for legal review.",
  "created_at": "2025-06-01T10:00:00Z",
  "updated_at": "2025-06-15T14:30:00Z"
}
```

The generator should fetch the roles, index them by `id`, and look up each entry of a group's `roles` array to print its `name` and `description`. A Compliance Access Key with `read:compliance_org_data` covers both the group list and the role list.